# Decision Guide: Which Package Type and Host for an MCP Registry Listing

An author listing an MCP (Model Context Protocol) server in the MCP Registry (currently in preview) picks a package type and declares it through `registryType` in the `packages` array of `server.json`. The supported types include npm, PyPI, NuGet and Cargo. For each of these four, the MCP Registry currently accepts exactly one host registry.

**Is the server an npm package?** Set `"registryType": "npm"`. The supported host is the npm public registry, `https://registry.npmjs.org`.

**Is it a PyPI package?** The value is `"pypi"`, an identifier looks like `database-query-mcp`, and the host must be the official registry at `https://pypi.org`.

**Is it a NuGet package?** Choose `"nuget"`, with an identifier such as `Username.AzureDevOpsMcp`. Support is limited to the official NuGet registry, `https://api.nuget.org/v3/index.json`.

**Is it a Rust crate?** Use `"cargo"` with the official crates.io registry, `https://crates.io`. A Cargo entry reads:

```json
{
  "registryType": "cargo",
  "identifier": "widget-mcp",
  "version": "0.3.0",
  "transport": {
    "type": "stdio"
  }
}
```

**Is the package hosted somewhere else?** Under these four types, an npm, PyPI, NuGet or Cargo package on any other registry falls outside current support.

The choice also determines how ownership is verified, since every package type has its own method. A technique that works for one type may fail for another. For example, an `mcp-name:` string hidden in a README's HTML comment works for PyPI and NuGet but not for Cargo, because crates.io strips HTML comments.